Some edits to a library's Claude-based book tagging service are needed just to make requests run on the target model. Others are matters of taste. The librarian-developer wants the first kind now and time to think about the second.

The final report of the `/claude-api hillclimb` workflow, which tunes an app against a fixed eval, supports that choice. It lists each change currently applied to the codebase with its one-sentence "why", taken from the `change.md` note written for that round, and one of two tags:

- `[REQUIRED]` marks a fix for something broken, such as a parameter that errors on the target model.
- `[TUNE]` marks a judgment call that raised the score but could reasonably be declined.

With the tags in place, the diff can be accepted selectively: the broken parameter's fix goes in, and a reworked genre instruction can wait.